**New to Claude for Education. Apart from research papers, what do students do with it?**

Three areas are worth trying. As a study aid, Claude can create practice questions on course material, explain complex concepts more simply, generate study guides and flashcards, and walk through problem-solving step by step. For productivity, it summarizes notes, builds to-do lists and study schedules, drafts emails to professors or classmates, and outlines presentations. In creative work, it brainstorms project ideas, helps develop characters or storylines, gives feedback on creative writing, and comes up with metaphors or analogies for concepts. Follow your university's academic integrity policies throughout, and don't use Claude to complete assignments you're meant to do on your own.